An architecture firm with 45 staff subscribes to a building-code lookup tool that runs on the Claude API. The tool's developer drafts a loop that registers all 45 logins with Anthropic, then adds entries for her own test scripts.

Both parts are unnecessary. Claude Platform's user profiles, which let Anthropic tell end customers' traffic apart, are counted per end customer. The architecture firm is one end customer, so it gets a single user profile rather than one for each employee. She creates it with `POST /v1/user_profiles` and sends the returned `uprof_` ID on every request made for anyone at the firm, whether a partner or an intern asked the question.

Her test scripts are her own usage, and her own usage doesn't need a user profile.